**Worked Example: A Continuous Endpoint, Dropout and Sensitivity Scenarios**

The Step 4 file (Protocol Operations and Statistics) of the clinical-trial-protocol skill in anthropics/healthcare tells Claude to draw on `waypoints/02_sample_size_calculation.json` throughout protocol Section 9, Statistical Considerations (about 600 lines), and to use its exact values in Section 9.2, Sample Size Determination. The effect size, standard deviation and sample size below are hypothetical.

**Assumptions.** Suppose the primary endpoint is mean change from baseline in systolic blood pressure at 6 months, the expected mean difference is 10 units and the common standard deviation is 15 units. A real draft would cite 2-3 similar trials for the difference. The test is a two-sample t-test or ANCOVA adjusting for baseline. Two-sided alpha is typically 0.05, power typically 0.80, and allocation 1:1 unless another ratio is specified.

**Dropout.** To allow for loss to follow-up, withdrawals and missing data, the skill applies this formula per arm:

```
Adjusted N = N / (1 - dropout rate)
```

The expected rate is typically 15%, supported by similar trials. For arithmetic only, a figure of 85 per arm becomes 85 / (1 - 0.15) = 100 per arm, or 200 across two arms.

**Sensitivity.** Three alternative scenarios each get a recalculated N per arm:

- An effect size 20% lower gives 10 × 0.8 = 8.
- An effect size 20% higher gives 10 × 1.2 = 12.
- A standard deviation 20% higher gives 15 × 1.2 = 18.

The section's conclusion warns that the study may be underpowered or overpowered if the actual effect size or variance differs substantially from the assumptions.